"We run on AWS, so Amazon's rules decide how our prompts are kept." A developer on a language-tutoring app says this in a design review, and a colleague asks which AWS route to Claude the app really uses.

That question settles the matter, because the two routes differ. Claude Platform on AWS follows the same data retention policy as the first-party Claude API, and Anthropic is the data processor there. On Amazon Bedrock, the cloud provider is the data processor, and Bedrock's own data retention and compliance policies describe the controls.

The tutoring app turns out to use Claude Platform on AWS, so the developer's statement is mistaken. The team should apply Anthropic's policy for the Claude API to its lesson prompts and replies. Had the app used Amazon Bedrock, the cloud provider's policies would have been the ones to read.